Wanting zero data retention (ZDR) on Amazon Bedrock for your company's own use means asking your Anthropic account team how to begin. If the ZDR is for your end customers, a dedicated setup procedure covers it, and Enterprise Frontier Safeguards (EFS) on Bedrock has a separate procedure too. None of these goals is reached by clicking **Link account** in the Verification Portal and following its usual steps. The link has to start from AWS.